A team lead at an events company has two ideas for an experiment. One has Claude fill in venue websites' enquiry forms, and the other has it work in a desktop spreadsheet program. She asks whether a single example project covers both.

The `browser-use-demo` in Anthropic's claude-quickstarts repository fits only the first. It is optimized for web automation and focuses exclusively on browser-based tasks, with DOM-aware features such as element targeting, page reading and form manipulation. DOM-aware means that it works with the structure of a page's elements. Computer use, shown in the same repository's computer use demo, provides general desktop control for any application, so it suits the second idea.

The two share many capabilities. Browser automation adds web-specific actions and can target an element by reference, called `ref`, as well as by coordinates.